**The ticket asks for a "reject" toggle**

A cosmetics brand has a dashboard of files that staff upload to Claude Enterprise. The product owner now wants a toggle that refuses formula sheets marked "Pre-launch," and the developer is hunting for a blocking option in the calls the dashboard already makes.

The dashboard's calls go to the Compliance API, whose role for Microsoft Purview sensitivity labels is to show them. Its `purview_sensitivity_labels` field (in beta, and not provided to some organizations) reports the labels that a file had at upload, through Get file metadata, the `files` entries of Get chat messages, and upload activities in the Activity Feed.

Deciding whether an upload is allowed or denied by its label is the job of label checks in Inference hooks. The ticket splits in two: the refusal goes into Inference hooks, and the dashboard keeps its Compliance API reporting.